**Safety Case and Transcript storage: turning off the copies**

Under **Safety Case and Transcript storage** in the Claude Console, the choice **Not copied to your storage** stops Transcripts and Safety Cases, and nothing else, from going to your customer-owned Amazon S3 bucket. It applies to workspaces in the Enterprise Frontier Safeguards (EFS) beta. A bucket that continues to receive Sealed Safety Data is still in use, so skip the remaining retirement steps: don't delete its storage destination, and don't remove Anthropic's access.